Developers whose branch is stacked on other branches can have Claude Code review the whole stack in a single run, a change Anthropic announced for the week of December 14–18, 2026. The results are organized branch by branch, and with the `--comment` flag every finding is posted to its own branch's pull request. The flag that turns on the stacked review is `--stack`, passed to `/code-review`:

```
/code-review --stack
```